# How Chatbase developed, stage by stage

Chatbase is an AI customer support platform that uses Claude. Anthropic's case study on the company describes its development in an order that can be laid out as stages, although it attaches no calendar dates to them.

**Stage 1: The idea.** Yasser Elsaid saw that emerging AI technologies like vector databases had the potential to change customer support. He studied demos showing how AI could engage in meaningful conversations with data, recognized what that could mean for customer service, and founded Chatbase.

**Stage 2: Document chat.** The first form of the product was a document chat interface.

**Stage 3: Enterprise demand.** Enterprise customers asked for more sophisticated features. Under that pressure, the document chat product evolved into a platform that helps companies automate support across multiple channels.

**Stage 4: Agents that act.** Chatbase connected to business systems through APIs, which allowed its AI agents to take direct actions in addition to conversing. With the Stripe integration, an agent can look up order status, check invoices and process refunds. Human oversight is available as an option for sensitive operations.

**Stage 5: E-commerce, in progress when the case study was written.** Chatbase was expanding into Shopify integrations so that AI agents could work as shopping assistants for its e-commerce customers. The case study presented this move as a demonstration that the platform adapts to different business needs through simple instruction changes.